**How do I filter the Compliance API local session list by user? I expected it to work like the remote list.**

You can't. `GET /v1/compliance/apps/sessions/local`, which lists Claude Enterprise sessions on users' machines, has no user or organization filters. It returns metadata, without transcript content, for every linked organization that your key can read.

Narrow it by time with `created_at.gte`, `created_at.gt`, `created_at.lt`, and `created_at.lte`. Each accepts an RFC 3339 timestamp that must include a UTC offset, such as `2026-07-01T00:00:00Z`. If you send both a lower and an upper bound, the upper must be later, or you get 400 Bad Request. Equal bounds are accepted only when you pair `created_at.gte` with `created_at.lte`.